# Troubleshooting Claude Tag: a thread changed after a guest joined the channel

**Applies to:** Slack channels where **How should Claude work in channels with guests** is **Channel only** and the **New** Claude Tag version answers.

**Symptom: Claude started a long-running thread over.**
Claude Tag settles which access applies when a conversation starts. A conversation that began with no guest in the channel got the same access as under **Full access**, but it doesn't keep that access once the first guest joins. The next message from a workspace member in the thread restarts the conversation with channel-only access, the reduced access that leaves out workspace and organization setup.

**Symptom: the guest received a notice instead of an answer.**
The guest wrote in the older thread before any workspace member did. In that case Claude posts the same notice as under **Restrict**, saying that it doesn't respond in channels that include guests. A message from a workspace member in the thread starts it over with channel-only access.

**Symptom: environment variables are missing, or network access differs.**
With a guest present, the session uses the standard environment rather than the environment set on the scope. The setup script, environment variables and network access level that you configured don't apply for as long as the guest is in the channel.

**Symptom: Claude won't publish a page.**
Artifacts are web pages hosted on claude.ai, and Claude doesn't publish them while a guest is present. Make the request from a channel that has no guests.

**After the last guest leaves.**
Conversations started when no guest is in the channel once again receive the same access as under **Full access**.